**Q: My workflow fires off lots of tiny requests to Opus 5.5, each returning a line or two. A coworker says to turn on fast mode. Worth it?**

It might not be. Fast mode runs Opus 5.5 on the Claude API with a faster inference configuration, and its gain is mostly in output tokens per second, not time to first token (how long before any response appears). Many short calls leave little output to speed up, yet you still pay two times the standard price. Fast mode fits when two conditions hold: the seconds saved are worth double the price, and the task needs Opus-5.5-level intelligence. Test it on your own eval before committing.